Picture a user who asks Claude Opus 5.6 to plan a database migration and then sees nothing while the model reasons. A streamed Messages API response can fill that wait with brief lines describing the work underway, each delivered as the thinking proceeds. The app uses them to signal progress without exposing the reasoning. Claude Platform calls these lines thinking titles. They are a beta feature for Claude 4 and later models, turned on with the `thinking-display-titles-2026-12-01` header and the display value `"titles"`.